**Q: Our key has both `claude_tag` scopes. I figured that covers everything for Bundle plugins, including looking up our plugin IDs. Right?**

Not the lookup. Managing a Claude Tag Bundle's plugins involves three scopes on the Enterprise Admin API key, and each covers a different job:

* `read:claude_tag` lets the key read a Bundle's plugins.
* `write:claude_tag` lets it change them.
* `read:plugins` lets it find your organization's plugin IDs.

With only the first two, you have the scopes for reading and updating the list of plugins a Bundle loads for Claude in Slack. Finding the `plugin_` IDs of your organization's plugins happens in the Plugins API, and that's what `read:plugins` is for. The Claude Tag API is in beta and restricted to Claude Enterprise organizations.